`availableModels`, set in a Claude apps gateway policy's `cli` or `code` block, is where the gateway gets the model list it sends to Claude Desktop in the bootstrap response from `/user/bootstrap`. The list excludes any model the policy blocks with `deniedModels` or with `availableModelsMatch: exact`. That exclusion filter requires Claude Code v2.1.299 or later on the gateway server.